**The promptable/non-promptable check before serving EFS or ZDR**

The promptable/non-promptable check is a step a Claude Platform builder completes before serving its own customers ("end customers") with Enterprise Frontier Safeguards (EFS) or, on certain models, zero data retention (ZDR). Each offering receives one of two labels. Promptable means end customers give Claude open-ended instructions and get open-ended output. Non-promptable means the product reliably limits the instructions, the output, or both. The label determines which requirements the offering must meet. If the answer is unclear, contact your Anthropic account team before going live, and treat the offering as promptable until you hear back.